Getting a business cited in ChatGPT, Claude and Google AI answers is the aim that one Claude marketplace listing gives for AEO and GEO, short for answer engine optimization and generative engine optimization. Claude can delegate that work, together with search engine optimization (SEO) and content marketing, to an AI growth agent. The listing belongs to Revnu, and the Revnu connector is how Claude hands these tasks over.